**Q: Smallest example of syncing one value across Zoom App instances?**

The shared counter in the Zoom plugin's Collaborate mode guide, in Anthropic's `knowledge-work-plugins` repository, does it with only four capabilities: `connect`, `postMessage`, `onConnect` and `onMessage`. Each increment updates the local count, re-renders and posts a `count-update` message. Receivers overwrite their own count with the value they receive.

```javascript
import zoomSdk from '@zoom/appssdk';

let count = 0;

async function init() {
  await zoomSdk.config({
    capabilities: ['connect', 'postMessage', 'onConnect', 'onMessage'],
    version: '0.16'
  });

  await zoomSdk.connect();

  zoomSdk.addEventListener('onMessage', (event) => {
    const msg = JSON.parse(event.payload);
    if (msg.type === 'count-update') {
      count = msg.count;
      render();
    }
  });

  render();
}

async function increment() {
  count++;
  render();
  await zoomSdk.postMessage({
    payload: JSON.stringify({ type: 'count-update', count })
  });
}

function render() {
  document.getElementById('counter').textContent = count;
}
```